Wen wrote a small helper script that reads a connected server's token out of Claude Code's configuration and reuses it for a health check. After an update, the check fails, and the script's log shows a placeholder where the token used to be.

The script calls `claude mcp get` on an MCP server, and Claude Code 2.1.346 changed that command to hide secret header and environment values. `Authorization` tokens are one example. Scripts that read those values now get this text instead:

```
[REDACTED]
```

Wen's health check was sending that literal placeholder. From 2.1.346 on, `claude mcp get` doesn't reveal secret header or environment values, so the helper has to take the token from somewhere other than that command's output.